A user types "show me what you can do with this," hoping for suggestions, and Claude Sonnet 5.5 begins producing a report, a video, or a presentation. Open-ended wording can lead the model there. The user can avoid it by saying in the request that ideas or a plan should come first. A developer can cover every conversation through the system prompt, instructing the model to deliver the ideas, options, or plan requested, then stop and leave everything unbuilt and unchanged until the user gives the go-ahead.